Grace manages purchasing for a chain of bakeries and orders from a dozen supplier sites, each laid out differently. The contractor automating her orders wonders how the agent can locate the right button on each site without hand-written selectors.

The Claude Messages API browser toolset includes a `find` action for this purpose. It takes a `query` string describing the element in natural language, such as "search bar" or "add to cart button", and returns up to 20 matches, each with an element reference. An optional `tab_id` picks the tab; without it, the action applies to the active tab.

```json
{
  "query": "add to cart button"
}
```

The returned references, which look like "ref_7", can serve as targets for later actions such as `left_click`. Because results stop at 20, a page listing many products may hold more matching buttons than one call returns.